**Q: Halfway through `/install-github-app` a browser tab popped open, and now Claude Code seems to be sitting there doing nothing. What am I supposed to do?**

That tab is the Claude GitHub App page at github.com/apps/claude, and it is a normal step in quick setup of the Claude Code GitHub Action. Install the app from that page and give it access to the repository that you are connecting. Installing the app grants it several permissions.

Once the app is installed, switch back to Claude Code and press Enter. Setup then moves on to selecting which workflows to add to the repository.